**A token chart that falls after caching is enabled**

A team turns on prompt caching for its Claude API calls, and its chart of prompt size drops sharply although the prompts are unchanged. The chart plots one field, which excludes tokens served from the cache and tokens stored into it. That field is `input_tokens`, and treating it as the full size is the mistake. Plotting the sum `cache_read_input_tokens + cache_creation_input_tokens + input_tokens` restores the real total, with the first two terms covering cache reads and cache writes.